Recounting tokens is the migration step that replaces Claude Haiku 4.5 measurements with ones valid for Claude Haiku 5.5. The old counts don't transfer, because the newer tokenizer yields about 30 percent more tokens for the same text and the rate varies with content. Count each prompt again, then revisit `max_tokens` values and cost estimates. Existing `max_tokens` values stay valid on Claude Haiku 5.5, but thinking tokens count toward them, so a small limit can end a response after a `thinking` block and before any text.